# Specification: queues for Look into verdicts

A daily job compares stored attestation activities from the Claude Compliance API Activity Feed with current Security posture results. Look into is the verdict for a mismatch that may need a person. The job sorts some of these verdicts into three queues.

**Queue 1: immediate (row 6).** The newest activity is `attested`, `changed`, or `renewed` with `completed`, and its `created_at` is later than the first run, meaning the `evaluated_at` of the first 200 kept for that organization. On the first run comparing it, `attestation` is `null` and `status` is `failed` with a `current_value`. The Security posture page may show a failing check as Passed, so review starts without waiting. When these conditions are not met, a `completed` activity facing a `null` `attestation` is Expected, unless `status` is `not_attested` or `failed` with a `null` `current_value`.

**Queue 2: placeholder rules (rows 10 and 11).** Row 10 has an `attestation` present while the store holds no activity, or only ones older than `attested_at`. Row 11 has `status` `failed` with a `null` `current_value`, and the newest activity is absent or not `control_failed`. There the store lacks an attestation as Failed; act once when `status` leaves `failed`.

**Queue 3: confirm first.** Other Look into verdicts wait until the next run that reads the organization repeats them. A 404, which an unserved organization returns on every run, is not a read. Examples:

- An `attested`, `changed`, `renewed`, or `cleared` activity is newer than a present attestation's `attested_at`, with no other activity from almost the same time: contact Anthropic support once. With such a second activity the verdict is Expected, since near-simultaneous changes can be stored in either order.
- A combination that no other row covers: flag for review once.